**An empty `strictKnownMarketplaces` list**

`strictKnownMarketplaces` set to `[]` in Claude Code managed settings shuts out every plugin marketplace source, the official marketplace included. Plugins synced from claude.ai are not affected, because Claude Code downloads them from each user's account and not from a marketplace. Turning off the organization's **Plugins and skills** setting on claude.ai stops those as well. To leave that setting on and stop synced plugins in terminal sessions, set `syncClaudeAiPlugins` (Claude Code v2.1.273 or later) to `false`:

```json
{
  "strictKnownMarketplaces": [],
  "syncClaudeAiPlugins": false
}
```